**Script for a setup call with a new Claude Managed Agents customer**

Use this when a customer wants their agents to reach our MCP server through workload authorization grants, the short-lived JWTs that Anthropic sends to our authorization server in exchange for access tokens.

**Open with status.** "This is a beta on the Claude API, under the `managed-agents-2026-04-01` header. Access to test a server is requested at https://claude.com/form/workload-authorization-grants."

**If retention comes up.** "Zero data retention (ZDR) doesn't apply, apart from self-hosted Managed Agents under Legacy ZDR. Sessions are stateful resources, and transcripts remain until you delete them."

**Ask which model the agents run.** Compare the answer with the supported IDs: `claude-haiku-4-5-20251001`, `claude-haiku-5-5`, `claude-sonnet-4-6`, `claude-sonnet-5`, `claude-sonnet-5-5`, `claude-sonnet-5-6`, `claude-opus-4-5-20251101`, `claude-opus-4-6`, `claude-opus-4-7`, `claude-opus-4-8`, `claude-opus-5`, `claude-opus-5-5`, `claude-opus-5-6`, `claude-mythos-preview`, `claude-mythos-5`, `claude-mythos-5-1`, `claude-mythos-5-2`, `claude-fable-5`, `claude-fable-5-1` and `claude-fable-5-2`.

**Request the issuer URL, but record it only from a confirmed sender.** The customer issuer is the Anthropic URL identifying their organization. Take it only through a channel where we can confirm the customer's identity; an unverified caller does not meet that bar. Check that it starts with `https://identity.anthropic.com/issuers/`.

**Discuss which agents get in.** "If we looked at your issuer alone, any agent in your organization could get access, so we apply your policy to each calling agent. Do you want one policy for all agents, or access limited by `workspace` or `agent_id`?" Note the answer and show the customer where to change it.